**People keep saying Claude Managed Agents replaces "the loop." I've never written one. What is it?**

It is the pattern below, a simplified Python agent on the Messages API. Each pass calls the model and appends `response.content` as an assistant message. On `end_turn` it stops. Otherwise it runs every `tool_use` block with your own `execute_tool` function and appends a `tool_result` in a user message.

```python
messages = [{"role": "user", "content": task}]
while True:
    response = client.messages.create(
        model="claude-opus-5-6",
        max_tokens=1024,
        messages=messages,
        tools=tools,
    )
    messages.append({"role": "assistant", "content": response.content})
    if response.stop_reason == "end_turn":
        break
    for block in response.content:
        if block.type == "tool_use":
            result = execute_tool(block.name, block.input)
            messages.append(
                {
                    "role": "user",
                    "content": [
                        {
                            "type": "tool_result",
                            "tool_use_id": block.id,
                            "content": result,
                        }
                    ],
                }
            )
```

Claude Managed Agents, in beta, replaces most of this code with managed infrastructure.